**Q: Developer question: what are Claude's interactive connectors built on, and is more of it open to us yet?**

Interactive connectors in Claude run on MCP Apps, which Anthropic's changelog describes as an extension. In the changelog entry announcing that interactive connectors can open the whole tool in Claude, beside the conversation or in full screen where the connector supports it, Anthropic also said that support for more of the MCP Apps extension was in public preview for developers. The entry named two of the parts covered by that support: app tools and embedded sites. At the time of the announcement, that expanded support was a public preview.